**Catching a wrong approach before implementation**

On longer or more complex work in Claude Code, redoing an implementation that started in the wrong direction is expensive. The way to prevent it is to have Claude look through the codebase first and put forward an approach that you approve before it implements anything. Claude Code provides this as plan mode, and complex tasks should begin there.